Why might a Claude Platform workspace be unable to move to **Legacy ZDR**, lack certain features, and have Access Transparency on with no off switch? All three can trace back to a single step, which is attaching the organization's own encryption key. That key is the customer-managed key, or CMEK. The block on Legacy ZDR and the loss of some features come with the attachment. Access Transparency may be turned on by it, and once on, it can't be turned off.